The proxy of an MCP tunnel in Claude Enterprise connects to MCP servers over IPv4 only. It also restricts destinations to addresses inside an allowed range, and for any other address it logs `IP validation failed`. The default allows only the RFC 1918 private ranges. You can allow another address range when an MCP server sits outside them.